**Diagnosing a tool input that will not parse**

When the accumulated input of a streamed Claude tool call is unusable, there are two suspects. Either the unvalidated fragments from fine-grained tool streaming simply formed invalid JSON, or generation stopped in the middle of a parameter, such as a long array of file lines. The response's stop reason identifies the cutoff. In that case a developer chooses between repairing what arrived and sending the request again with a larger limit. The stop reason to look for, and the parameter to raise, are both named `max_tokens`.